**Why Claude went silent after someone rated a reply**

If a Slack thread shows a notice opening with `:mute: Claude is muted in this thread` and Claude no longer posts there, someone may have rated a reply negatively. Claude Tag attaches a pair of buttons for rating to some replies, not to all of them, and choosing the thumbs-down button is what mutes that thread. People who react with the 👎 emoji won't see this effect, because a reaction doesn't mute anything.